A game developer's leaderboard page has started loading slowly as players pile up. He suspects one database lookup and wants to know what is dragging it down and whether an index would help.

The `mongodb-query-optimizer` skill in the MongoDB (Self-Managed MCP) plugin helps with MongoDB query optimization and indexing. Its description sets a condition: use it only when the user asks for optimization or performance. It gives example questions such as "How do I optimize this query?", "How do I index this?" and "Why is this query slow?". The developer's problem meets that condition, so he should ask in those terms, for instance "Why is this query slow?" about the leaderboard lookup. A request that has nothing to do with optimization or performance falls outside what `mongodb-query-optimizer` is meant for.